**One of our users hit stop halfway through an answer in Claude Code on her laptop. She saw a couple of paragraphs before canceling. Will those show up when we pull the session through the Compliance API?**

They won't. When the client closes the connection or cancels the request before the response completes, the response isn't captured, and partial output already streamed to the client is left out.

In the transcript from the local session messages endpoint (Claude Enterprise, sessions on users' machines), that turn appears with an empty `content` array, `provenance.type` of `content_unavailable` and `provenance.reason` of `client_aborted`. The `provenance` field describes how content was captured. You'll see this reason only on assistant-role turns, never on user messages.